A property management startup runs a setup script that creates one assistant per apartment building. The developer sees that a rate-limited call recovers by itself, while a server error ends the script immediately, and wonders whether retries are broken.

The Anthropic Go SDK is behaving as designed. Some create methods, among them `client.Beta.Agents.New()` in the beta part of the client, follow a narrower retry rule so that they don't produce duplicate resources. Exactly two situations trigger a retry. One is a 429 Too Many Requests response from the Claude API. The other is a failure to connect, where the request never left the SDK. What these cases share is that the API has not processed the request, so sending it again cannot result in a second agent for the same building. Most other methods, such as `client.Messages.New()`, retry in more situations, including 5xx server errors.